**A cleanup step when you press Enter in Claude Code**

Pressing Enter in the Claude Code prompt triggers a cleanup of pasted text. Content copied from another place may hold characters that don't show on screen, and Claude Code takes those out of the paste at that keypress. The characters it removes in this step are invisible Unicode characters, and the step matters only when the paste carries some.